**Subject matter experts in the agent development loop**

Subject matter experts (SMEs) belong in the development loop of an agent, according to Carl Johnson, a sales development leader at Anthropic, who drew the recommendation from building Anthropic's buying agent. Using Claude Managed Agents and Claude Code saved the engineers time, and they spent more of it with the sales team shaping a customer-centric experience. The team was able to test the agent early and often, which led to quick iterations.